**Making a Python MCP prompt accept input**

A prompt template on an MCP server often needs a value that changes per request, such as which document to format. In Python, that value becomes an argument of the function decorated with `@mcp.prompt()`, and writing `{doc_id}` inside an f-string interpolates it into the instruction text. The explanation of what the argument means is attached with `Field(description=...)`:

```python
doc_id: str = Field(description="Id of the document to format")
```